**I've bid on plenty of contracts. My understanding is that the grant-rfp-writer skill in Anthropic's Small Business plugin won't accept an eyeballed page count, and that it cares which time zone the deadline is in. Have I got that right?**

Yes on both. The skill's pre-submission check, which runs before anything is sent, requires every page and format limit to be respected, "measured not estimated." A guess that a section probably fits within its limit does not satisfy that item. The check also requires the deadline to be confirmed in the solicitation's time zone, so the time that counts is the one in the zone the solicitation names.